An engineering director wants to trial automated sign-off on a single repository and leave everything else alone. She asks whether she must take all of Anthropic's pull request agents together, and whether enabling one switches on another.

Claude Ship's three agents, Code Review, PR Steward and Claude Approvals, are adopted separately, repo by repo. She doesn't need all three.

There is one dependency. Claude Approvals follows an approval policy, and a policy that uses Claude's review also runs Code Review on that repo. Such a policy decides when Code Review runs there, and the Code Reviews it starts are billed. That billing applies in observe mode too, the mode where Claude Approvals posts its decision but approves nothing. If her trial policy uses Claude's review, she should budget for Code Reviews from the start.